A new Claude Design project automatically inherits the organization's design system, provided that the system has already been set up. Brand colors, fonts and components are in place from the start, with no brand assets to upload and nothing to configure. On Team and Enterprise plans, two actions are restricted: only an Owner or Primary Owner can share a design system with everyone in the organization or set the default.